# Code review: a context meter built on the TypeScript Agent SDK

The submitted function summarizes an `SDKContextUsage` object, the structured `/context` report that the TypeScript Agent SDK exports from v0.3.232.

```typescript
import type { SDKContextUsage } from "@anthropic-ai/claude-agent-sdk";

const KNOWN = ["model", "total_tokens", "raw_max_tokens", "percentage",
  "categories", "mcp_tools", "memory_files", "agents"];

function summarize(usage: SDKContextUsage) {
  if (usage.percentage > 100) throw new Error("bad report");
  if (Object.keys(usage).some((k) => !KNOWN.includes(k))) throw new Error("unknown field");
  return usage.categories
    .filter((row) => row.name === "Messages")
    .reduce((sum, row) => sum + row.tokens, 0);
}
```

**Comment 1: a percentage above 100 is legitimate.** `percentage` is `total_tokens` expressed as a rounded share of the window in `raw_max_tokens`. Because `total_tokens` is an unclamped estimate, it can go past the window, and the percentage then passes 100.

**Comment 2: unknown keys must not fail.** Claude Code extends this type with new optional fields and does not reshape the old ones, so unrecognized keys should be ignored. The list also omits the existing optional fields `over_limit` and `skills`.

**Comment 3: filter on `kind`.** Each `SDKContextUsageCategory` is one row of the breakdown. Its `name` is only the label that `/context` prints, such as `Messages`, and its `tokens` may be zero. The field for classifying rows is `kind`: `used` is content occupying the window, `free` is the window that remains, `buffer` is the compaction reserve, and `deferred` covers tool schemas that Claude Code keeps out of the window. Deferred rows are listed for awareness and do not count in the usage calculation.

```typescript
function usedTokens(usage: SDKContextUsage) {
  return usage.categories
    .filter((row) => row.kind === "used")
    .reduce((sum, row) => sum + row.tokens, 0);
}
```